Working offline is a requirement for a Claude for Legal dashboard, which is why it carries no animations, no frameworks and no external fonts. Color is restricted to six choices: blue shows status, gray is neutral, and red, orange, yellow and green mark severity. Both limits belong to the "Keep it boring" rules of `references/dashboard-template.md`, the dashboard template in Anthropic's claude-for-legal repository.